**Walkthrough: wiring a customer-managed key into the `eu` region**

Suppose a platform serves Claude through Google Cloud's EU multi-region endpoint with Enterprise Frontier Safeguards (EFS, beta). Its `eu` bucket already exists in `europe-west4`, it has signed in with admin access through the `ant` CLI, and it has chosen to use its own encryption key.

It first creates the Cloud KMS key. The location should fit the platform's data residency rules, and the same key could later serve further EFS regions.

```bash
gcloud kms keyrings create KEY_RING \
  --project=KEY_PROJECT_ID --location=LOCATION

gcloud kms keys create KEY \
  --project=KEY_PROJECT_ID --keyring=KEY_RING --location=LOCATION \
  --purpose=encryption --protection-level=hsm
```

The EFS key service then receives two roles. Because the region is `eu`, the address contains `ar-eu`; serving `us` or `global` as well would mean repeating both grants with `ar-us` or `ar-global`.

```bash
gcloud kms keys add-iam-policy-binding KEY \
  --project=KEY_PROJECT_ID --keyring=KEY_RING --location=LOCATION \
  --member=serviceAccount:cmek-service@pinnacle-antfort-ar-eu.iam.gserviceaccount.com \
  --role=roles/cloudkms.cryptoKeyEncrypterDecrypter

gcloud kms keys add-iam-policy-binding KEY \
  --project=KEY_PROJECT_ID --keyring=KEY_RING --location=LOCATION \
  --member=serviceAccount:cmek-service@pinnacle-antfort-ar-eu.iam.gserviceaccount.com \
  --role=roles/cloudkms.viewer
```

In the Python SDK, registration returns an ID beginning with `ekey_`, which the platform saves. That ID goes into the data controls update, the call that names the buckets and keys Anthropic should use. Both `external_key_ids` and `buckets` are keyed by region, so each holds an `eu` entry. The first argument is the number of the project that calls Claude.

```python
import anthropic

client = anthropic.Anthropic()

external_key = client.organization.external_keys.create(
    display_name="efs-google-cloud-eu",
    provider_config={
        "type": "gcp",
        "key_name": "projects/KEY_PROJECT_ID/locations/LOCATION/keyRings/KEY_RING/cryptoKeys/KEY",
    },
)
print(external_key.id)

controls = client.beta.organization.providers.google.projects.data_controls.update(
    "123456789012",
    cmek={"type": "enabled", "external_key_ids": {"eu": external_key.id}},
    storage={
        "type": "enabled",
        "buckets": {
            "eu": {
                "project_number": "BUCKET_PROJECT_NUMBER",
                "bucket_name": "YOUR_BUCKET_EU",
            },
        },
    },
)
```